**Q: I'm fairly new to this and my manager keeps asking me things like how many people signed up last month. Can the Data Engineering plugin help me get answers from our warehouse?**

It can. The Data Engineering plugin, available in the Claude plugin marketplace, lets you query your data warehouse in natural language to answer business questions. One of its sample prompts is almost exactly your manager's question: "How many active users signed up last month?" It also profiles tables and checks data freshness, as in "Profile the customers table and check freshness." For following data through your pipelines, it traces lineage in either direction, upstream or downstream.